**Q: I've written several Claude skills as plain instructions. At what point is it worth shipping actual code with one?**

The skill-creator guide in Anthropic's plugin-dev plugin gives two conditions: the same code is being rewritten repeatedly, or deterministic reliability is needed. When either holds, the code belongs in the skill's `scripts/` directory, an optional folder alongside the required `SKILL.md` file that holds executable code in Python, Bash or similar languages.

As its example, the guide names `scripts/rotate_pdf.py` for PDF rotation tasks. Rotating a PDF requires rewriting the same code each time, so storing the script in the skill is helpful there.